**Tracing SDK calls such as listing models or uploading files**

Listing models or uploading a file through the Anthropic SDK leaves an OpenTelemetry span in the trace, called `anthropic.models.list` or `anthropic.files.upload`. Such a span is a childless `CLIENT` span produced by the SDK. It hangs under whichever span the application had current when it made the call, and it is parentless otherwise. Any SDK method that sends a request and isn't described individually in Anthropic's OpenTelemetry span reference follows this pattern, written `anthropic.<resources>.<method>`.